A command-line tool for a community theater's props inventory prints `response.content[0].text` and breaks once the agent starts using tools, since the first item is sometimes reasoning and sometimes a call.

With interleaved thinking, Claude can think after a tool result, so a Messages API response from Claude Opus 5.6 can start with a thinking block. Python code handles this by looking at each block's type:

```python
for block in response.content:
    match block.type:
        case "thinking" if block.thinking:
            print(f"Thinking: {block.thinking}")
        case "tool_use":
            print(f"Tool call: {block.name}")
        case "text":
            print(block.text)
```

The guard `if block.thinking` prints only thinking blocks that contain text. The `tool_use` case prints the tool's name, and the `text` case prints Claude's words. To read the reasoning, the request sets `thinking={"type": "adaptive", "display": "summarized"}`, and the loop runs on every response.